Every quarter, a calendar reminder tells Oluwaseun, a systems administrator at a software company that uses the Anthropic API, to reopen Anthropic's pages and compare them with a saved copy. He is trying to spot changes in where Anthropic and the companies that process data for it operate, and he may notice them months late.

Anthropic offers a way to get this news pushed to him. Customers who subscribe to Anthropic's Trust Center News Feed receive proactive updates about where Anthropic or its Subprocessors operate. The Subprocessor list is where Anthropic documents the multiple cloud service providers it uses to process customer data for commercial products such as Claude Enterprise and the Anthropic API. By subscribing to the Trust Center News Feed, Oluwaseun gets location updates without depending on his own quarterly comparison.